**I administer Claude Tag for our Slack. I assume there's no way to narrow which channels Claude searches?**

There is one. The Claude Code 2.1.283 release gave Claude Tag an admin setting called "Channels Claude can search". It restricts Claude's Slack search to the public channels that Claude has been added to, so channels outside that group are left out of its searches. You can set it at three levels: for the organization, for a workspace, or for an individual channel.